A tutoring platform's Python backend keeps its identity token in memory, so when Claude API logins fail there is no file to inspect. It passes the Anthropic Python SDK a token provider, a function that fetches a JWT-SVID (a short-lived identity token) from the Idira Secure Workload Access (SWA) Agent for Workload Identity Federation.

To read the claims, fetch a JWT-SVID where the workload runs. Set `SPIFFE_ENDPOINT_SOCKET` to the Agent socket (`unix:///tmp/swa-agent/public/api.sock` in Kubernetes, `unix:///run/swa-agent/api.sock` on VMs and bare metal), then use py-spiffe:

```python
import base64, json
from spiffe import JwtSource

with JwtSource() as source:
    svid = source.fetch_svid(audience={"https://api.anthropic.com"})
payload = svid.token.split(".")[1]
claims = json.loads(base64.urlsafe_b64decode(payload + "=" * (-len(payload) % 4)))
print("iss:", claims["iss"])
print("sub:", claims["sub"])
print("aud:", claims["aud"])
print("lifetime (seconds):", claims["exp"] - claims["iat"])
```

The script adds `=` padding to the payload before base64url-decoding it.